**How to Run the Agent Battle Health Check**

The `/cwc-fix` command in the Agent Battle workshop (anthropics/cwc-workshops, where a cloud agent drives a local Minecraft bot) begins with a diagnostic script. The command says to run all of it and draw conclusions afterwards.

```bash
echo "── processes ──"
ps -eo pid,comm,args | grep -E 'java.*server.jar|node.*bot.js|node.*server.mjs|cloudflared' | grep -v grep
echo "── bot state (local) ──"
curl -fsS -m 3 http://localhost:8088/state 2>&1 | head -c 400 || echo "(unreachable)"
echo "── relay registration ──"
. .env.setup 2>/dev/null
[ -n "${RELAY_URL:-}" ] && curl -fsS -m 5 "${RELAY_URL%/}/p/${RELAY_KEY}/status" 2>&1 || echo "(no .env.setup — run ./setup.sh first)"
echo "── event server ──"
curl -fsS -m 5 "${LEADERBOARD_URL:-http://localhost:8888/api}/leaderboard" 2>&1 | head -c 200 || echo "(unreachable)"
echo "── recent errors ──"
tail -20 /tmp/mc-server.log /tmp/mc-bot.log /tmp/event-local.log 2>/dev/null
grep '\[relay\]' /tmp/mc-bot.log 2>/dev/null | tail -10
```

1. Read the process list. A missing `java` process means the server died. A missing `node bot.js` process means the bot died, often through heap exhaustion after a long run or a kick from the server.
2. Compare that list with the bot state. A live process whose state cannot be reached indicates a hung bot. This case and both cases in step 1 are handled with `./setup.sh --restart`.
3. Look at the relay block. The script sources `.env.setup` and requests the status URL built from `RELAY_URL` and `RELAY_KEY`. The message "(no .env.setup — run ./setup.sh first)" appears when `RELAY_URL` is unset and also when the request itself fails.
4. Check the event server line. The leaderboard request uses `LEADERBOARD_URL` and falls back to `http://localhost:8888/api` when that variable has no value.
5. Finish with the last 20 lines of each of the three logs and the last 10 `[relay]` lines from the bot log.